The `httpx` library, which carried HTTP traffic for the `0.x` releases of the Anthropic Python SDK, is no longer actively maintained. With v1, the SDK moved its HTTP layer to a fork that keeps the same API, classes and behaviour while including security fixes. That fork is called `httpx2`, and the Pydantic team maintains it as a drop-in continuation of `httpx`.